Enterprise plans gained a way, in beta, to list Claude Tag sessions that were started in Slack and to read the transcripts of those sessions. Anthropic announced the capability in the changelog for Claude Code 2.1.323, limiting it to Enterprise plans and to sessions begun in Slack. The interface through which these sessions and transcripts became available is the Compliance API.